Managing users and roles, analyzing privileges and working with audit logs are three security tasks on an SAP HANA database that can be handled from Claude Code. All three sit in the security category of a plugin that exposes 150+ database tools through the Model Context Protocol (MCP). The Claude marketplace lists that plugin as SAP HANA CLI.